# Troubleshooting: a Claude plugin is missing where you expected it

Chat and Cowork read plugins from your claude.ai account, while Claude Code reads them from the machine it runs on. That split explains several missing-plugin symptoms.

**You installed it in the terminal, and it isn't in chat or Cowork.** An install made with `claude plugin install` belongs to the machine at user, project, or local scope, as does one made with `/plugin` in a session. Command-line installs aren't added to your account. Add the plugin at https://claude.ai/customize/plugins, in claude.ai or the desktop app. That install is attached to your account for the organization you're in.

**You added it on claude.ai, and Claude Code doesn't show it yet.** Start a new session. An account install, including one from the plugin directory, appears in Claude Code as a synced plugin at the next session start.

**It worked in Claude Code once and then vanished.** Check whether you loaded it this way:

```
claude --plugin-dir <path>
```

This loads the folder for one session only. The file-based route for chat and Cowork is **Add > Upload plugin** with a zip of the folder.

**You can't find the directory.** In Claude Code, `/plugin directory` is available in v2.1.287 and later, so check your version. On the plugins page, the directory is browsable in chat on Free, Pro, Max, Ultra, Team, and Enterprise plans, and in Cowork on paid plans. On Team and Enterprise plans, an Owner may have removed the directory as a source for the organization.